`usage`, spelled `Usage` in the C# and Go SDKs, is the field of a Claude Managed Agents dream that holds its exact token totals for billing. A dream is a research preview job that reorganizes an agent's memory store. The field updates while the dream is `running`, and it might keep changing for a few seconds after a cancellation. In Python:

```python
dream = client.beta.dreams.retrieve(dream.id)
print(f"status={dream.status} input_tokens={dream.usage.input_tokens}")
```